**Display mode values in the MCP Apps SDK**

The MCP Apps SDK defines three display mode values: `inline`, `fullscreen`, and `pip`. A display mode describes how a view, one rendered instance of an MCP App's UI, is shown. `sidebar` is not a defined value, and using it in `availableDisplayModes` or `requestDisplayMode` produces an invalid params error. On the web and in Claude Desktop, Claude reports `inline` for a view in the conversation and `fullscreen` for a view in the side panel or filling the chat area.

```js
// Defined values, in the App constructor's second argument
{ availableDisplayModes: ["inline", "fullscreen"] }
```